Two things end an agent's working cycle: completion of the task, or a stopping condition such as "pause here for human review." Until then, the agent that received the user's task keeps planning, acting through whatever tools it has, looking at the results and adjusting. This continuous loop of perceiving the environment, deciding what comes next and acting toward a goal is how Anthropic characterizes single-agent systems in its guide "Building effective AI agents."